Ravi freelanced for a year and used Claude in his terminal under his own account. He has now joined a company with a Claude Enterprise plan. Each time he opens a session he is still signed in with the old account, and he is thinking about reinstalling the tool to get the sign-in prompt back.

Claude Code, the command line tool he is using, has a command for this situation. A user who is already logged in through a different account can run it inside a session to select a different login method:

```
/login
```

To switch to the company plan, Ravi then selects "Claude account with subscription", which leads to an OAuth prompt. He picks his Enterprise plan and clicks "Authorize". The same `/login` route works for moving to a Team plan subscription.